# Principal Access Boundary policies for Claude Tag's Google Cloud identity

When Claude Tag calls Google Cloud through workload identity federation, its reach follows IAM grants wherever they are made. A project outside your Google Cloud organization that grants the identity access is reachable by default. A Principal Access Boundary policy narrows this by listing your organization, folders or projects. After binding, Google Cloud blocks covered permissions on any resource that none of the identity's policies include, regardless of the roles that resource grants. The policy is optional; leave it out if Claude is meant to work with other organizations.

Two limits shape what the boundary does. It applies only to the permissions Google lists for the policy's enforcement version, so an unlisted permission remains usable beyond your organization. It also cuts off Google-owned public resources such as BigQuery public datasets, unless you make the identity eligible for resources in the Google-owned organization.

Creation and binding need different roles. The person creating the policy holds `roles/iam.principalAccessBoundaryAdmin` on the organization. The person binding it holds `roles/iam.principalAccessBoundaryUser` on the organization plus a role for the target principal set.

The binding target is whichever principal set contains the identity Claude acts as:

| Connection form | Bind to | What the set holds |
| :- | :- | :- |
| Without a service account | The workload identity pool's principal set | All identities in the pool |
| With a service account | The principal set of the service account's project | All service accounts, workload identity pools and Google Cloud agent identities in that project |

In the second case, list the service account's project in the policy as well, because Google's list covers permissions on service accounts. Since that set is wide, put the account in a dedicated project or add a binding condition on `principal.type` or `principal.subject`.